The Salesloft integration for Claude has four tools with conversations in their names. One is a search tool, `search_conversations`. The other three end in `_by_id`: `conversation_by_id`, `conversation_recording_by_id` and `conversation_transcript_by_id`. Conversations are among the subjects that the Salesloft listing on the Claude marketplace says users can ask Claude about.